**Our Meta conversion numbers never match what analytics or the CRM shows, and I've spent years arguing about it in meetings. Does the Meta Ads Skills - Automations.app plugin for Claude have anything for that?**

It does. The plugin from Automations.app includes a skill called meta-ads-attribution-reconciliation, which reconciles Meta-attributed conversions, meaning the conversions credited by Meta, with analytics and CRM (customer relationship management) data. The skill carries out the comparison using three things: explicit windows, conversion definitions, and time zones. Put another way, it works from stated windows, from what counts as a conversion, and from the time zones involved when it lines up Meta's figures against the analytics and CRM figures.